**New to this: in the MCP Tunnels Helm chart, where do I change gateway settings like logging?**

Put them under `gateway.config` in your values file. The MCP Gateway is the Anthropic-provided component of MCP Tunnels (private beta) that routes Claude's requests to your internal MCP servers, and the chart passes every field under `gateway.config.*` through to the gateway's config file. Three settings are commonly adjusted: `log_level`, `upstream.allowed_ips`, and `upstream.tls`, which applies to routes with `https://` URLs. For example:

```yaml
gateway:
  config:
    log_level: info
    upstream:
      allowed_ips:
        - 10.0.0.0/8
```

Routes live in the same place, under `gateway.config.routes`, where each one maps a subdomain prefix to an upstream MCP server URL.